**Architecture decision record: removing static keys from a Kubernetes service that calls Claude**

*Context.* Our ticket-tagging service runs on Kubernetes and calls the Claude API with a long-lived static API key. We want to stop storing that key, and we want a script that shows which rate limits apply to us.

*Option A: Workload Identity Federation.* Launched on May 4, 2026, this feature let a workload authenticate to the Claude API with short-lived OIDC tokens issued by its own identity provider. The providers named at launch were AWS IAM, Google Cloud, GitHub Actions, Kubernetes, Microsoft Entra ID, Okta, SPIFFE, and more. Setup meant configuring issuers and federation rules in the Claude Console. Token exchange and refresh were left to the SDK, which did both automatically.

*Option B: Claude Platform on AWS.* Launched on May 11, 2026, it exposed the Claude API through native AWS endpoints, with IAM authentication and AWS billing, on infrastructure that Anthropic manages. Its coverage included the full Messages API, Files API, and Message Batches API, plus Claude Managed Agents, Agent Skills, code execution, and tool use.

*Decision.* We choose Option A. Kubernetes is a named provider, and we have no reason to move to AWS endpoints or AWS billing. A team that wanted its Claude charges billed through AWS would have grounds to pick Option B.

*Consequences.* We configure the issuer and federation rules in the Console, and the service needs no refresh loop of its own. For the limits script, an administrator uses the Rate Limits API, released on April 24, 2026, which allowed administrators to programmatically query the rate limits configured for their organization and workspaces.